Staff at a funeral home use a small Go program to draft service announcements with Claude. They keep retyping "no jokes, formal tone" at the top of each request and would like that instruction set once in the code.

A system prompt fits: it is a standing instruction sent in its own field of the Claude API request. In the Anthropic Go SDK that field is `System` on `anthropic.MessageNewParams`, next to `Messages`. Its type is a slice, `[]anthropic.TextBlockParam`, so even one sentence is written as an element with a `Text` value:

```go
message, err := client.Messages.New(context.TODO(), anthropic.MessageNewParams{
	Model:     anthropic.ModelClaudeOpus5_6,
	MaxTokens: 1024,
	System: []anthropic.TextBlockParam{
		{Text: "Be very serious at all times."},
	},
	Messages: messages,
})
if err != nil {
	panic(err)
}
```

The `messages` slice then holds only what the staff type, such as the date and location of the service.